Pool owners describe trouble in their own way. A swimming pool equipment seller gets messages like "pump hums, water's gone cloudy, and did my neighbor's order come with the same timer?" The developer has hand-built dozens of input signals for an older classifier, yet such messages still end up under "Miscellaneous" for staff to read.

Two traits here favor ticket routing with Claude through the Claude API. The text is complex and unstructured, which traditional machine learning often struggles with and which demands extensive feature engineering. The tickets are also ambiguous or outliers, which traditional systems frequently misclassify or default to a catch-all category. Claude classifies from content and context, without relying on strict ontological structures (rigid category schemes), and it interprets nuance better. Replacing the hand-built signals with a Claude classification prompt potentially leaves fewer misrouted or unclassified tickets needing manual intervention.